**How Claude learns when and how to call your function**

Suppose you have finished a tool function, such as `get_current_datetime`, and want Claude to call it in conversations. Claude needs something to read that explains which arguments the function expects and how it is meant to be used. The next step in building tool use is therefore to create a JSON schema for the function. That schema serves as the tool's documentation for Claude, covering both the moment to call the tool and the way to call it.